**Q: A colleague told me the Trend Analysis part of a metrics-review output tries to explain causes and doesn't just describe the movement. True?**

Your colleague has it right. In the review produced by the metrics-review skill of Anthropic's Product Management plugin, Trend Analysis addresses three things for each metric worth discussing. It states what happened and how significant the change is. It then gives why the change likely happened, with the attribution based on known events, correlated metrics and segment analysis. Finally, it judges whether the change is a one-time event or a sustained trend. Note the word "likely": the skill asks for a probable explanation. This part also covers only metrics worth discussing, so not every number necessarily gets its own write-up.